**We're porting a Managed Agents integration from Python to Go and Java. Is the mount path field spelled the same everywhere?**

The casing changes by SDK. For a file resource in Claude Managed Agents (beta), the field that sets where a file appears in the sandbox has these names:

- `mount_path` is the default spelling, and the one your Python code uses.
- `mountPath` is used in the Java and PHP SDKs.
- `MountPath` is used in the C# and Go SDKs.

Your Go port therefore needs `MountPath`, and the Java port needs `mountPath`. The value means the same thing in every language: `/data.csv` puts the file at `/mnt/session/uploads/data.csv`. Watch the enclosing array too, since `resources` becomes `Resources` in C# and Go.